**Claude Code v2.1.305: permission warnings in interactive sessions**

v2.1.305 is the Claude Code version from which interactive sessions show two permission rule problems as short rows below the startup banner. Before v2.1.305, an interactive session printed the full "matches no known tool" warning (an unrecognized tool name) and the full "is not matched by file permission checks" warning (a path rule on `Write`, `NotebookEdit`, `MultiEdit`, or `Glob`) on stderr instead of showing a row.